**Can I run the Claude Code Base Action without storing a long-lived Anthropic key in my repo secrets? I'd rather not keep one around.**

Yes. The Claude Code Base Action (`anthropics/claude-code-base-action`), which runs Claude Code inside GitHub Actions workflows, supports Workload Identity Federation as an alternative to a static API key or OAuth token. The exchange happens in two steps. First, the action fetches the workflow's GitHub OIDC token. Then the Claude Code CLI trades that token for a short-lived access token.

There is one prerequisite: the job needs the `id-token: write` permission.

```yaml
permissions:
  contents: read
  id-token: write
```

With that permission granted, you supply federation inputs such as `anthropic_federation_rule_id` in place of `anthropic_api_key` or `claude_code_oauth_token`.